**FHIR export in clinical-note-extract**

The clinical-note-extract skill, in Anthropic's anthropics/healthcare GitHub repository, pulls structured data out of clinical notes against a user-defined schema and validates each record. As an optional last step it can export those validated records as FHIR resources. The skill instructs Claude to offer the export when the user names FHIR as the target format. If the user does not name FHIR, the output stays as flat records, which are the default.